List RBAC Role Permissions is an endpoint in the organization part of the Claude API. It returns the list of permissions that a single RBAC Role grants. The call uses the GET method, and the role to inspect is named in the URL through the `rbac_role_id` path parameter, which takes the place of the braces in the path below.

```
GET /v1/organizations/rbac_roles/{rbac_role_id}/permissions
```